**One environment variable too few**

A developer templating deployment settings for a language-flashcard app adds a single variable for "where Claude is". A reviewer comments: does that mean where the model does its computing, or where the stored data sits? The developer had assumed these were one setting.

On Claude Platform they are two, and both fall under data residency:

- **Inference geo** controls where model inference runs, that is, where the model processes a request.
- **Workspace geo** controls where data is stored at rest.

Each control answers one half of the reviewer's question. To describe or change where flashcard requests are processed, look at inference geo. To describe or change where data is kept at rest, look at workspace geo. The template needs a line for each.